Ultrareview, the research preview cloud code review in Claude Code (`/code-review ultra`), has two status messages for a review that can't deliver normally. Claude says the review was stopped if its cloud session was stopped or archived on claude.ai before the review finished. Claude says the session wasn't found if the cloud session was deleted, or if you have signed in to a different Claude account or organization since launching the review.